A call-center coaching product analyzes conversations for airlines and for one hospital network, all through the same Claude organization. The team wants Anthropic's safeguards program for its clients and wonders whether that organization qualifies.

It doesn't. An organization that processes protected health information (PHI) doesn't get Enterprise Frontier Safeguards (EFS) on Claude Platform. The opposite answer has a cost too: confirming in the Verification Portal that an organization processes no PHI rules out HIPAA readiness for it, and the choice is hard or impossible to reverse.

What happens next depends on the portal. If it creates or links another organization for customer use, the Organization Admin carries out the remaining setup steps there. If it offers no other organization, the team stops and asks its Anthropic account team. PHI must never be sent to a workspace that uses EFS.